**We're moving off the Claude Skills API beta and our database has saved Skill version identifiers. Which ones go in URLs now?**

Once you stop sending the `skills-2025-10-02` header, Skills API URLs identify a version of an Agent Skill by its version ID, which begins with `skver_`, as in `skver_01AbCdEfGhIjKlMnOpQrStUv`. Under the beta header, the identifier in URLs is an epoch-microsecond string such as `"1759178010641129"`.

Sort your saved values by kind. Wherever you stored an epoch-microsecond version, store the version's `id` in its place, or use `latest`. IDs that you captured under the beta with the `skill_version_` prefix are accepted as input without the header, so those still work when you pass them in.